A ferry pilot must deliver an aircraft across several regions and needs stops along the way that suit it. Some airfields have runways that are too short, some lack the right fuel, and some cannot be used when flying on instruments. Checking every candidate one at a time would be slow. The Airfield Directory plugin in the Claude marketplace supports planning routes across regions, and its listing names four filters: IFR capability (whether instrument flight rules operations are supported), fuel type, runway length and community ratings. The ferry pilot can filter by the aircraft's fuel type and the runway length it requires, add IFR capability where instrument flying is expected, and use community ratings to choose among the airfields that remain.